**The `component_action` WebSocket message**

`component_action` is the client-to-server WebSocket message in the UI State and Components System of the email agent demo (anthropics/claude-agent-sdk-demos). It triggers an action from a component. Besides its type, it carries a string `instanceId` for the component instance, a string `actionId` for the action to run, and a `params` object with the action's parameters.

```typescript
{
  type: 'component_action',
  instanceId: string,
  actionId: string,
  params: Record<string, any>
}
```